An end customer without Enterprise Frontier Safeguards (EFS) is still someone an Amazon Bedrock platform can serve with Claude. The platform, meaning the company offering Claude to its own customers, creates a user profile for them, which identifies them to Anthropic, and leaves out the attestation while doing so. No Bedrock project is needed. Should their requests be retained, Amazon handles storage and review. Serving them Claude Fable models or Claude Opus 5.6 also requires the account's retention mode to be set to `aws_review` in each Region used.